**Session event stream**

The session event stream in Claude Managed Agents (beta) lets you follow an agent's work in real time. It also serves sessions that target a self-hosted environment, where Claude runs on Anthropic's side and a worker on your infrastructure executes each tool call and posts the result back. Tool inputs and outputs still flow to Managed Agents in that arrangement. Reading an output file on the worker host shows a result afterward, while the stream shows the work as it happens.